Momentic lets its customers describe their tests in plain English, then runs through the interface to verify that everything works before a release ships. In Anthropic's announcement of Claude's general availability in Microsoft Foundry, the company said: "We found Claude Opus especially suited to this, and running it on Azure Foundry we now serve millions of tokens per minute with the reliability our customers depend on." The quotation names Claude Opus without a version number.